Marta builds test fixtures for a Git hosting tool. She had Claude run a script that created a `HEAD` file and an empty `refs` folder in a scratch directory, and moments after the command finished, both were gone.

The cause is Bash sandboxing in Claude Code, the feature that runs Claude's shell commands in a sandbox with limits on writes and network hosts. Once a sandboxed command ends, Claude Code can rename or delete any new entry named `HEAD`, `objects`, or `refs`. Entries with those names can make a folder look like a bare git repository. An entry that Marta creates herself is not exempt. Claude Code can also delete a new `.git` file or a new, empty `.git` folder. To get a deleted file, link, or empty folder back, she closes the Claude Code sessions in that folder and recreates it.